**`DISABLE_PROMPT_CACHING_SONNET` and `DISABLE_PROMPT_CACHING_OPUS` scope**

In Claude Code, `DISABLE_PROMPT_CACHING_SONNET` and `DISABLE_PROMPT_CACHING_OPUS` turn off prompt caching only for your default version of that model. For example, if your default Sonnet is Sonnet 5.6, setting `DISABLE_PROMPT_CACHING_SONNET` to `1` leaves caching on for Sonnet 5. Disabling caching for a version other than the default calls for the all-models variable:

```bash
export DISABLE_PROMPT_CACHING=1
```